**Q: Is there a cap on how many credentials one Claude Tag Bundle can hold, and how would I know I've hit it?**

Yes, a Bundle can hold only so many credentials, which are the secrets that Claude Tag adds to requests from sessions using that Bundle. You find out when you try to add one more. In the beta Claude Tag API, `POST /v1/organizations/claude_tag/bundles/{bundle_id}/credentials` responds with HTTP 400 and `credential_limit_exceeded` in `error.details.error_code` when the Bundle already holds as many credentials as it can. Only a create request returns this code, so error handling for other credential calls, such as an update, doesn't need to expect it.